To work out which Claude API version a Go program's requests use, look at the release date of its SDK's major line and ask which API version was current then. That is the rule in the Anthropic Go SDK. The step that changes the answer is an upgrade to a new SDK major version, which brings the API version that was current at its own release. Major version 2, imported as `github.com/anthropics/anthropic-sdk-go/v2`, began using `2026-10-21` with 2.0.0.